**Q: Just finished my first voice chat with Claude on my iPhone and a prompt popped up about voice chat data. What happens with each button?**

That prompt appears after your first voice conversation in Claude for iOS or Android, and it asks whether Anthropic may use your voice chat data. Tapping "Allow" opts you in to sharing voice recordings, which Anthropic uses to improve voice mode and dictation. Tapping "Not now" leaves sharing switched off, so the default applies: your speech becomes text and the recording is deleted.

Sharing is offered on Free, Pro, Max, and Ultra plans, but not on Team or Enterprise plans or to organizations with zero data retention (ZDR).